**I'm short on time. Does the Description-Discernment lesson on Claude Academy leave me with anything usable, and do I start a fresh AI chat for it?**

You come away with a concrete lesson plan, and you don't start fresh. The exercise in this Teaching AI Fluency lesson is called "Creating Your Loop Scenario" and is estimated at 10 minutes. You continue the AI conversation that you had in Exercise 2, the previous exercise. Tell your AI partner that you are now designing a lesson focused on the Description-Discernment loop, the practice of building shared context with AI through sustained conversation, and that it should rest on the same scenario as before.